**Decision guide: which Claude Code 101 lesson matches your question?**

Claude Code 101 is a Claude Academy course about Claude Code. If you arrive with one specific need, use its lesson titles to find where to look.

*You do not have Claude Code set up yet.* Go to the part called "Your first prompt". It holds two lessons: "Installing Claude Code", followed by "Your first prompt".

*Claude Code is installed, but you have never prompted it.* Stay in that same part and open its second lesson, "Your first prompt".

*You want a sequence of steps for everyday work.* The "Daily workflows" part opens with a lesson on the explore → plan → code → commit workflow.

*Your question is about managing context or reviewing code.* Those topics also belong to "Daily workflows", in the lessons "Context management" and "Code review".

*You want to adapt Claude Code to your own use.* Turn to "Customizing Claude Code", which has five lessons, listed in this order:

- The CLAUDE.md file
- Subagents
- Skills
- MCP
- Hooks

A rough sorting rule covers these cases. Setup and a first attempt belong to "Your first prompt". Working habits, namely the four-step workflow, context and review, belong to "Daily workflows". A question that names CLAUDE.md, subagents, Skills, MCP or hooks belongs to "Customizing Claude Code". For example, a developer asking about code review would pick "Daily workflows", while one asking about subagents would pick the customization part.